**I'm chasing odd caching behavior with one provider and want to rule caching out. How do I switch it off in Claude Code?**

Set one of these environment variables to `1`:

| Variable | Disables prompt caching for |
| - | - |
| `DISABLE_PROMPT_CACHING` | All models |
| `DISABLE_PROMPT_CACHING_HAIKU` | The default Haiku model |
| `DISABLE_PROMPT_CACHING_SONNET` | The default Sonnet model |
| `DISABLE_PROMPT_CACHING_OPUS` | The default Opus model |
| `DISABLE_PROMPT_CACHING_FABLE` | Fable only |

For example:

```bash
DISABLE_PROMPT_CACHING=1 claude -p "hello" --output-format json
```

Turning caching off is occasionally useful for debugging caching behavior with a specific model or provider. Without caching, the API reprocesses your full history on every turn. The Sonnet and Opus variables cover only your default version of that model.